Starting a Zoom integration for his university's advising office, Malik worries that Claude will commit him to a framework before he has decided whether he wants one.

The `rivet-sdk` skill in the partner-built Zoom plugin for Claude leaves that choice to him. It says that Zoom Rivet, a Node.js framework bundling Zoom auth handling, webhook receivers and typed API wrappers, is recommended for faster server-side scaffolding but is not mandatory. The skill therefore tells Claude to confirm the user's preference at the start of planning with this question: "Do you want Rivet SDK, or direct OAuth + REST without Rivet?" Malik can take Rivet for the quicker scaffolding, or he can answer that he prefers to work with OAuth and Zoom's REST API directly.